**Task budget spend is not a sum of input tokens**

Task budget spend is the number of tokens Claude generated or saw for the first time during an agentic loop. It cannot be found by totaling the input a client transmitted. Anthropic's three-request example sent about 20,820 tokens altogether while 19,000 counted against the budget, and the prompt-cached input on requests 2 and 3 was larger still. Task budgets are advisory, set through `task_budget` in `output_config`, and available in beta on the Claude API with `task-budgets-2026-03-13`.